Dynamic filtering, the web search tool feature in which Claude runs code to filter search results before they enter the context window, depends on the model. It is available with Claude 4.6 and later models, and with Claude Mythos Preview. The request also needs a tool version that includes the feature, meaning `web_search_20260209` or later.